An MCP (Model Context Protocol) chatbot connects to its server in one method and calls tools later from another, so the connection has to outlive the method that opened it. In the Python "Build an MCP client" tutorial, which requires MCP Python SDK 2.4.0 or higher, `connect_to_server` returns with the server still connected, and the link is closed only by `cleanup`. The object responsible for this is an `AsyncExitStack`, stored as `self.exit_stack`, whose `enter_async_context` method receives the `Client`:

```python
self.client = await self.exit_stack.enter_async_context(
    Client(
        server_params,
        mode="auto",
        client_info=Implementation(name="mcp-client-python", version="1.0.0"),
    )
)
```